# If-then rules for operators of self-hosted Managed Agents

These rules apply to `self_hosted` environments in Claude Managed Agents (beta header `managed-agents-2026-04-01`), where a worker on your host executes each session's tools.

**If you want one component to do everything,** use `EnvironmentWorker` from the Python, TypeScript or Go SDK. It polls, sets up and runs tools.

**If you decide how each session is handled,** for instance by launching a sandbox, use `work.poller()` (TypeScript: `new WorkPoller()`; Go: `environments.NewWorkPoller()`).

**If the work is already claimed and only tools need running,** give a session ID and tool list to `client.beta.sessions.events.tool_runner()` (TypeScript: `client.beta.sessions.events.toolRunner()`; Go: `client.Beta.Sessions.Events.NewToolRunner()`).

**If a downstream job reads `/mnt/session/outputs`,** change it. That directory, and the system prompt instruction to copy deliverables there, belong to Anthropic's cloud sandboxes. A self-hosted worker uploads no deliverables, and files remain where the agent put them, typically under the working directory.

**If you fetch skills yourself,** set their executable permissions. The `ant` CLI and SDK workers do this from the bundle's recorded permissions, placing skills in `<workdir>/skills/<name>/`.

**If workers release idle sessions at different times,** compare how they start. The CLI (`--max-idle`) and `EnvironmentWorker` (`max_idle`; TypeScript: `maxIdleMs`; Go: `MaxIdle`) default to 60 seconds. The `cma-sandboxes` Helm chart uses 30 minutes, adjustable through `sandbox.idleTimeout`.

**If you raise `max_concurrent_calls`** (TypeScript: `maxConcurrentCalls`; Go: `MaxConcurrentCalls`) above its default of 1, or lift it with `None` (TypeScript: `null`; Go: `-1`), make your tools safe to call concurrently, because different session threads then overlap. A single thread stays sequential unless the session has async tools. In that case only calls to the same built-in tool take turns, with `write` and `edit` treated as one.